**Q: How does the Zoom plugin suggest I lay out a macOS app that uses the Zoom Video SDK? What talks to what?**

The partner-built Zoom plugin in Anthropic's knowledge-work-plugins GitHub repository covers this on the macOS Architecture Concept page of its Video SDK skill. The user interface layer is made of AppKit or SwiftUI views, and those views talk to a component named the Session Coordinator. The coordinator makes two outbound calls: one to the Zoom Video SDK for macOS and one to a Token API. The page's flowchart, written in Mermaid's text syntax, states these links as follows:

```
UI[AppKit/SwiftUI Views] --> Coord[Session Coordinator]
Coord --> SDK[Zoom Video SDK macOS]
Coord --> TokenAPI[Token API]
```

No link runs from the views directly to the SDK or to the Token API. Both are reached through the Session Coordinator.